Event alerts from live video can be sent to a webhook that the user configures, and recorded moments can be searched. This starts with connecting a live RTSP feed for continuous analysis and indexing. In the Claude marketplace, the listing that offers this under "Monitor and search live video" belongs to the VideoDB connector.